**Collector URLs that leave a signal on the Claude apps gateway relay**

Claude Code (v2.1.265 or later) keeps a telemetry signal on the Claude apps gateway relay when the collector URL in a managed policy uses plain `http://` to a non-loopback address, includes a query or fragment, or doesn't end in `/v1/<signal>`. A URL addressed to the gateway's own host also keeps the relay path and its session token. Claude Code appends the signal path to the base `OTEL_EXPORTER_OTLP_ENDPOINT`, but the full path must be written out in a per-signal variable like `OTEL_EXPORTER_OTLP_METRICS_ENDPOINT`.

```yaml
env:
  OTEL_EXPORTER_OTLP_METRICS_ENDPOINT: https://otel-collector.example.com:4318/v1/metrics
```